A retailer's security team runs an hourly scanner over Claude transcripts. Conversations keep growing after the first fetch, so the developer re-downloads everything each hour, which is slow.

The Compliance API for Claude Enterprise organizations offers a narrower route for local sessions, those run on users' machines. The `updated_at.gte` filter returns sessions whose last inference call is at or after a given time. Poll with overlapping windows, placing each bound a few minutes before the previous run's start. If the last run began at 10:00 UTC:

```bash
curl --fail-with-body -sS -G \
  "https://api.anthropic.com/v1/compliance/apps/sessions/local" \
  -H "x-api-key: $ANTHROPIC_COMPLIANCE_ACCESS_KEY" \
  -H "anthropic-version: 2026-10-21" \
  --data-urlencode "updated_at.gte=2026-07-09T09:55:00Z"
```

Overlap produces repeats, so three steps follow. Deduplicate the sessions on `id`, fetch each transcript again from `GET /v1/compliance/apps/sessions/local/{session_id}/messages`, and deduplicate the messages on `id`.